An in-house lawyer at a fintech company follows several US federal agencies. She wants to know where a monitoring tool would get their rules and deadlines, and whether she must hunt down a feed for each agency.

For federal regulators she does not. The cold-start-interview skill of the regulatory-legal plugin, in Anthropic's claude-for-legal repository, uses the Federal Register API (federalregister.gov/api) as the default for any federal regulator on the watchlist, the list of regulators the plugin monitors. The skill describes the API as the stable primary source for US federal agencies, returning structured data by agency, document type, effective date and comment deadlines. When she runs `/regulatory-legal:cold-start-interview`, Claude applies this default in the first step of feed setup, where free feeds are mapped to the regulators she named.